Halima, a freelance developer, moves between client machines and sometimes forgets which API keys she has set on which laptop. She wants to find out about a missing key early, in a message she can understand.

When she uses the GoodMem plugin for Claude, a memory infrastructure plugin for AI agents, that check comes first. GoodMem validates SaaS provider credentials before API calls are made, and it gives clear error messages for missing keys. The SaaS providers are the hosted services that supply embeddings, language models and rerankers; the ones GoodMem supports include OpenAI, Cohere, Voyage, Google, Jina, Anthropic and Mistral. If Halima asks for an operation that depends on a provider whose key is absent, the validation comes ahead of the call and the error points to the missing key. The plugin's configuration can be done via environment variables or interactively in chat.